`Downloadable` is the property that a C# client checks on each listed file of a Claude Managed Agents session (beta) before fetching it. Any file where it isn't `true` is skipped. The others are fetched with `client.Files.Download` and copied from `ReadAsStream()` into a local file. In this code, `files` comes from `client.Beta.Files.List` and `outDir` is a `DirectoryInfo`:

```csharp
await foreach (var file in files.Paginate())
{
    if (file.Downloadable != true) continue;
    using var download = await client.Files.Download(file.ID);
    await using var target = File.Create(Path.Combine(outDir.FullName, file.ID));
    await (await download.ReadAsStream()).CopyToAsync(target);
}
```

The target path uses `file.ID`, since `file.Filename` was chosen by the agent or the uploader.